A TypeScript developer at a photo agency has a tool that wipes a collection, and he wants nothing deleted until a person ticks a box.

The `build-mcp-server` skill in Anthropic's `mcp-server-dev` plugin gives a canonical pattern using elicitation, where an MCP (Model Context Protocol) server pauses a tool call to show a native form. The handler first checks the client's capabilities, since the SDK throws if elicitation isn't advertised. It acts only when the action is `accept` and `confirm` is true.

```typescript
const caps = server.getClientCapabilities();
if (caps?.elicitation) {
  const r = await server.elicitInput({
    mode: "form",
    message: "Delete all items? This cannot be undone.",
    requestedSchema: {
      type: "object",
      properties: { confirm: { type: "boolean", title: "Confirm deletion" } },
      required: ["confirm"],
    },
  });
  if (r.action === "accept" && r.content?.confirm) {
    await deleteAll();
    return { content: [{ type: "text", text: "Deleted." }] };
  }
  return { content: [{ type: "text", text: "Cancelled." }] };
}
```

Clients without the capability need fallback text after this block.